**A code review flags a "missing" multiagent opt-in**

A reviewer reads a pull request that gives a Claude Managed Agents agent a roster of subagents and asks where the extra beta opt-in went. Nothing is missing. Letting a coordinator delegate within a session requires no header of its own. The SDK's agent and session methods, those under `client.beta.agents.*` and `client.beta.sessions.*`, already send the only one involved on each call without being told to: `managed-agents-2026-04-01`.